A `pause_turn` message in the Anthropic Go SDK tool runner is sent back unchanged so that the API resumes the turn. Tool changes queued with `AddTools`, `AddToolParams`, `RemoveTools` or `RemoveToolsByNames` (beta `inline-tools-2026-09-15`) then go out one request later, since the API does not take a tool change directly after a paused turn. They wait as well when the runner starts by resuming a stopped turn. A compaction scheduled with `CompactBeforeNextTurn` (beta `compact-2026-09-04`), which swaps the history for a summary, carries the queued changes unless it follows the final message.